**I told my team that nothing from our work account ever gets copied out of Microsoft 365 when we use Claude's connector. Was I right?**

Not entirely. For work or school accounts, Claude's Microsoft 365 connector operates as a secure proxy. Your original documents, emails and files remain in your tenant, the connector retrieves data only on demand during active queries, and it doesn't cache file content.

There is an exception. For some files and email attachments, Claude can request the original through the connector and save a copy outside Microsoft 365, either in the cloud environment or on the computer where Claude is running. That capability is rolling out gradually and isn't available to every organization.